**Q: We're a GitOps shop and never ran `helm install`. The MCP tunnel compromise commands are for Helm or Docker Compose. Which are ours?**

**A:** Helm's. A Claude Enterprise MCP tunnel installed with Argo CD or `kubectl apply` (Kustomize included) follows the Helm instructions wherever its tool has none of its own. When stopping the stack, drop `helm uninstall`, and on Argo CD turn off automated sync before running anything. After the Owner archives the tunnel, run these, which cut open calls:

```bash
kubectl delete deployment,replicaset -n mcp-tunnel -l app.kubernetes.io/instance=mcp-tunnel --cascade=orphan
kubectl delete pod -n mcp-tunnel --grace-period=1 \
  -l app.kubernetes.io/instance=mcp-tunnel,app.kubernetes.io/component=gateway
kubectl -n mcp-tunnel get pods
```